Gunnar administers cloud accounts for a retailer that groups them under AWS Organizations, with separate child accounts for each product team. The teams want Claude Code on Amazon Bedrock, and he has started a spreadsheet to track logging in to each account and filling out the same form.

The form in question is the use case form, which Amazon Bedrock requires before an Anthropic model is first invoked. Normally it is submitted once per AWS account. With AWS Organizations, Gunnar can submit it a single time from the management account by calling the `PutUseCaseForModelAccess` API. The identity making that call must hold the `bedrock:PutUseCaseForModelAccess` IAM permission. Approval then extends to the child accounts automatically, so he does not need to repeat the submission for each product team, and the tracking spreadsheet can go.